One credential in a Claude Managed Agents self-hosted setup is never created by the operator. Anthropic issues it per session, on the work item that the worker claims. Whoever holds it can post events for that session and read or write the memory stores the session has attached, so it goes into the sandbox handling that session and nowhere else. Baking it into an image, leaving it on a shared volume and writing it to a log are all ruled out. This credential is the work-item `secret`, `ANTHROPIC_WORK_SECRET`.